**Q: We've got Smart Summary enabled in our Zoom Windows client, but nothing is being summarized yet. Where does the actual start call go?**

The call belongs in `onSmartSummaryStateEnabledButNotStarted`, the Zoom Meeting SDK for Windows callback for a feature that is enabled and ready to start. It passes an `IMeetingStartSmartSummaryHandler*`. If the handler's `IsForRequest()` returns false, the app can begin the summary directly with `StartSmartSummary()`. The Zoom plugin's example in Anthropic's knowledge-work-plugins repository treats a true value as another user's request to start and leaves that branch without a call. Starting AI Companion features such as Smart Summary requires host privileges.

```cpp
void onSmartSummaryStateEnabledButNotStarted(
    IMeetingStartSmartSummaryHandler* handler) override 
{
    if (handler) {
        if (handler->IsForRequest()) {
            // Request from another user to start
        } else {
            handler->StartSmartSummary();
        }
    }
}
```